**Lecture notes: "remains" and "can remain" after a project delete**

In the Compliance API for Claude Enterprise, a 200 from Delete project on a claude.ai project in the new projects experience establishes that the project is gone. It does not establish that everything connected to the project is gone. The leftovers fall into two grades of certainty.

| Content | After a successful delete |
| --- | --- |
| Artifacts that the sessions published | Remain |
| Files that sessions left on users' computers or self-hosted runners | Remain |
| Remote sessions | Some can remain |
| Sessions from before an upgrade from a classic project | Can remain |
| Scheduled tasks | Some end, others can keep running |
| Files that users uploaded | Can remain |
| Chats | Some can remain |

The first two rows are definite. Both are output of the project's sessions, and the call leaves both in place. The other rows are possibilities, so neither "deleted" nor "kept" can be assumed for a given item.

Two of those rows are easy to misjudge.

*Pre-upgrade sessions.* Up to the moment of the delete, the API lists them under the new project. A reader of that list might expect them to vanish with the project, yet membership in the list is no promise of removal.

*Uploads.* Attaching a file to a message in a project gives the project a copy of its own. There are then two things to account for, the user's upload and the project's copy. Removing the copy through Delete file can leave the upload, and removing the whole project can leave it as well.